**Q: Minimal Python example of one MCP tool creating something and another tool updating it?**

Return a handle (a unique ID for the record) from the first tool and accept it in the second. These two `@mcp.tool()` functions belong to a room booking MCP (Model Context Protocol) server:

```python
import uuid

events = {}

@mcp.tool()
def create_event(name: str) -> dict:
    """Start planning an event. Returns an event_id."""
    event_id = str(uuid.uuid4())
    events[event_id] = {"name": name, "rooms": []}
    return {"event_id": event_id}

@mcp.tool()
def add_room(event_id: str, room_id: int) -> str:
    """Book a room for an event. Needs the event_id from create_event."""
    events[event_id]["rooms"].append(room_id)
    return f"Booked room {room_id}."
```

Here `event_id` is the handle. This simplest version keeps records in the in-memory `events` dictionary, which is lost on restart and isn't shared between server copies. When you host the server, replace the dictionary with one database that all copies share.